The committed artifact is the thread running through Anthropic's AI-native SDLC playbook, its guide to an AI-driven software development lifecycle (SDLC). Each stage ends by writing an artifact to version control, and the next stage begins by reading it. The artifacts include intent.md, spec.md, plan.md, the diff and its tests, the PR with its review findings, and the incident record. The chain of commits doubles as the audit trail: who asked for what, what the agent produced and who approved it.